**`client.messages.stream` in the Anthropic Ruby SDK**

`client.messages.stream` is the streaming helper of the Anthropic Ruby SDK. Calling it returns a `MessageStream`. That object is a Ruby `Enumerable` with two jobs: it emits events while the response arrives, and it accumulates those events into messages. In the example, `anthropic` is the client.

```ruby
stream = anthropic.messages.stream(
  max_tokens: 1024,
  messages: [{role: :user, content: "Say hello there!"}],
  model: :"claude-sonnet-5-6"
)

stream.each { |event| puts(event.class) }
```